**Now that compaction keeps my tool-using agent from outgrowing the context window, how do I keep it from consuming tokens indefinitely?**

Use the compactions themselves as a rough meter. On long tasks with many tool-use iterations, total token consumption can grow significantly. With threshold compaction on the Claude Messages API (beta `compact-2026-01-12`), set `pause_after_compaction` to true in the `compact_20260112` edit, so that the API stops after generating each summary. Your client increments a counter at every pause and checks it against a budget. When the budget is reached, you conclude the task gracefully by asking for a wrap-up.

The result is an estimate of cumulative usage, not an exact total. A pause normally has the `compaction` stop reason, but it is `refusal` if safeguards block the summary. Looking for the `compaction` block catches every pause.